**Briefing: how the Canopy build plan checks the agent's work**

*Background.* Anthropic's riv2025-long-horizon-coding-agent-demo repository, created for the AWS re:Invent 2025 demo and since archived, includes `prompts/canopy/BUILD_PLAN.md`, the specification for a JIRA-like project management app called Canopy. The agent's output goes in `generated-app/`, an npm-workspaces monorepo. Its workspaces are shared (the API contract, Phase 1, written first), infrastructure (CDK stack, Phase 2a), backend (Lambda handlers, Phase 2b), frontend (React/Vite app, Phase 3) and e2e (end-to-end tests, Phase 4).

*Test layers.* The strategy lists six kinds of testing:

- Unit tests for the filter parser, date utilities and calculations
- Component tests of key UI components with Testing Library
- Integration tests of full workflows with Cypress or Playwright
- Manual testing of each integration test scenario
- Cross-browser checks on Chrome, Firefox, Safari and Edge
- API integration tests of data persistence via Lambda/DynamoDB

*Where things live.* The Playwright specs `api.spec.ts` and `app.spec.ts` belong to `e2e/`. The files `tests.json` and `claude-progress.txt` sit at the root beside a strict ES2022 `tsconfig.base.json`. API Gateway, Lambda, DynamoDB and S3/CloudFront are defined in `infrastructure/lib/canopy-stack.ts`, with `bin/canopy.ts` as the CDK app entry point.

*Screenshots.* Playwright can capture the app only while the dev server is running. The agent launches it with `pnpm dev &`, waits for "VITE ready" or "Local: http://localhost:6174", and only then screenshots http://localhost:6174. A connection failure calls for confirming that the server is actually running. Images are filed per issue in `screenshots/issue-$ISSUE_NUMBER/`, each with a descriptive kebab-case name and a short unique hash from `$(date +%s | tail -c 7)` or a similar command.